**Q: Got `human_review_not_available` from the Claude API's beta Organization API. Did part of my update go through anyway?**

No part of it was applied. The `human_review_not_available` error, returned with HTTP status 400, means that human review can't be set the way you asked on that Workspace, so the request changed nothing.

For the next step, read the error's `message`, which says what to do instead. The details object, `BetaHumanReviewNotAvailableErrorDetails`, carries `error_code: "human_review_not_available"`, and your code can match on that value to recognize the case before showing the `message` to whoever made the change.